**`GET /project_tag_keys` at startup**

`GET /project_tag_keys`, the List Project Tag Keys endpoint, belongs at the beginning of every run of code that uses the Claude Admin API's beta project tag endpoints:

```text
GET https://api.anthropic.com/v1/organizations/apps/project_tag_keys
```

The response decides whether the run continues. A `404` error from this request means the code should stop the run there, before it goes on to set tags or add values.